# Self-check quiz: project names and project tag filters

These questions cover reports by project and project tag in the Usage and Cost Analytics API, a beta that uses the header `analytics-usage-cost-2026-08-24`.

**1. A row's ID starts with `chan_`. Which call might give its name?**
Get Project Usage. Get Chat Project Usage is the wrong call for this prefix and serves IDs that start with `claude_proj_`. An upgraded project can be listed under both kinds of ID.

**2. A Go program calls Get Project Usage and gets `""` in `ProjectName`. Is this a bug?**
No. The field `project_name` is `null` for a private project, a deleted project, or a project without a name. Go shows that as `""`, Python as `None`, Ruby as `nil`, and Java as `Optional.empty()` in `projectName`. A name might never be available for that ID.

**3. A `claude_proj_` project is absent from Get Chat Project Usage for one week. What can you try?**
Widen the dates. The call omits projects that had no chat activity from `starting_date` to `ending_date` (`StartingDate` and `EndingDate` in Go and C#, `startingDate` and `endingDate` in Java and PHP). A longer range, starting as far back as January 1, 2026, can return the name if the project had chat activity in it.

**4. The stored tag value is `Platform`, and the filter sends `platform`. What's the risk?**
An empty result, because tag values are case-sensitive.

**5. A filter names a tag key that the organization never created. What comes back?**
It depends on the entry. A value on that key matches no usage, and an empty entry on that key matches all usage.